Anthropic's Claude Platform documentation includes a set of in-depth production guides to common use cases. There are five of them: ticket routing, customer support agent, content moderation, legal summarization, and commerce agent. Each guide explains how to build that particular use case with Claude, which is designed to excel in a variety of tasks.